After an hour of back-and-forth, a procurement lead finally has a renewal brief from Claude Cowork that reflects how her team negotiates. Five category owners report to her, and she does not want each one to repeat those corrections.

She can capture the work as a skill. A plugin skill such as /vendor-review, from the Operations plugin, is a starting point that a few minutes of conversation can customize, and a task can also be saved as a skill of her own. She types:

```
Make what we've done in this task so far into a skill, or edit the /vendor-review skill with my feedback.
```

From then on it runs with her standards. The customized /vendor-review carries her standard fallback positions, her redline format, and what Legal will and won't accept. She shares it with teammates so every category owner enters renewals with the same prep.